Picture an agent building a financial model under an outcome, a goal with a rubric in Claude Managed Agents (beta). The grader finds gaps in the first draft, and the agent begins a new iteration. The second draft passes, the outcome is finished for good, and the session becomes `idle`. On the event stream, these two moments are `span.outcome_evaluation_end` events. The `result` of the first is `needs_revision`, and the `result` of the second is `satisfied`.